Sales-call transcripts get imported into a coaching tool written in Python, with each line's speaker held in a variable. After the move to Anthropic Python SDK v2, the type checker raises two complaints, though nothing fails at runtime. Both affect type checking only.

First, `MessageParam` is now a union with one type per role, so `{"role": role, "content": text}` matches no member when `role` can hold more than one role. Building the dict one role at a time resolves it:

```python
def to_message(role: Literal["user", "assistant"], text: str) -> MessageParam:
    if role == "user":
        return {"role": "user", "content": text}
    return {"role": "assistant", "content": text}
```

Second, pyright reports `message["content"]` on the beta type `BetaMessageParam`, because `content` is optional in `BetaSystemMessageParam`. Either read it with `message.get("content")` or check first that `message["role"]` is not `"system"`.